**Managing page restrictions, space themes and space settings in Confluence Cloud**

Restrictions on viewing or editing a single Confluence Cloud page are read and set through the v1 API by content ID, with `GET/PUT /rest/api/content/{id}/restriction`. Space-wide configuration is addressed by space key instead. Reading, setting or deleting a space's theme uses `GET/PUT/DELETE /rest/api/space/{key}/theme`. For space settings, `routeOverrideEnabled` among them, Anthropic's confluence-api skill in the claude-tag-plugins repository points to `GET/PUT /rest/api/space/{key}/settings`, which is also v1.